A release manager, Oskar, wants pull requests to keep merging after his Claude Enterprise organization moves from the chat-only to the unified HIPAA configuration. The move can't be undone, so preparation comes before the Primary Owner applies it:

1. Record which settings are on and each connector's tool permissions, since earlier settings aren't restored automatically.
2. In GitHub, remove any required Claude Code Review check. Claude Code Review becomes unavailable, and pull requests that need the check can't merge.
3. Plan a replacement for MCP tunnels, which become unavailable, existing ones included.
4. Ask members to save work from Cowork in the cloud, because they can't open it afterward.
5. Have IT update Claude Code and Claude Desktop and prepare members' computers. Older versions stop working.

The organization should also have members back up local work and decide who turns inference hooks back on right away.